A hotel group's head office runs one reporting job that reads plugin lists for several of its organizations, passing `organization_id` each time. The engineer assumes that each organization named in a request absorbs that traffic, and plans to run all the reads in parallel.

Counting works differently in the Plugins API for Claude Enterprise. A read that passes `organization_id` counts against the limit of the organization in which the key was created. If the key has no organization of its own, the read counts against the parent organization's limit. All of the job's reads therefore draw on one allowance of 300 requests per minute.

Creating extra keys in that same organization adds nothing, because the limits are counted across all of an organization's keys. They are, however, separate from the organization's other Admin API limits, so the job does not need to share a throttle with those calls.